**OneNote and Claude's Microsoft 365 connector**

OneNote isn't a supported file type in the Microsoft 365 connector. With a work or school account, notebooks are listed in SharePoint search results because they're ordinary files in your libraries, but any attempt by Claude to read one returns this error:

```
mime type 'application/msonenote' is not allowed
```

The workaround is to export the pages or sections you need to Word or PDF in the same library. Claude can open both of those formats.